**Runbook: hardening an unattended invoice-reconciliation run**

*Scope.* An agent on Claude Managed Agents (beta) has dynamic workflows enabled and reconciles a month of invoices in a workflow run, a job that the agent plans itself and divides among many agents. Typical duration is about 40 minutes. The agent has no `bash` tool.

*Method.* Every change below is an edit to the agent's system prompt, because the agent writes the workflow from what that prompt says. Four kinds of line are available: second-look review, failure rule, date and time, and time limit. Add the ones that the job calls for, in the domain's own terms. This runbook uses the last three.

**Step 1: contain failures.**

```text
One agent failing must not fail the run. List an invoice whose agent failed as not covered.
```

The first sentence keeps a single failure from ending the whole run, and the second makes the gap show up in the findings.

**Step 2: supply the clock.** Deciding whether an invoice is overdue requires today's date, which a run's agents don't know.

```text
Take the current time inside the workflow and give the date and time to every agent.
```

The missing `bash` tool is no obstacle, since the workflow can read the clock today. The value is in UTC, and the API doesn't promise this behavior.

**Step 3: shorten the lifetime.** A run lives 24 hours by default, and the agent can set less.

```text
Give the run a two-hour time limit.
```

Two hours is three times the expected duration. Pick a value a few times longer than the work should take and below 24 hours.